**`source.client` means something different per frame type**

`source.client`, the app-kind field in Inference hooks requests for Claude Enterprise organizations, points at a different app depending on the hook event. Prompt frames and tool call frames normally use it for the app that sent the user's latest message in the conversation. A file frame uses it for the app that uploaded the file. Remote control adds an exception: a user may operate a session on their computer from a phone, and the value can then be the computer's, such as `"cli"`.